Anthropic's Terms of Service set a firm boundary on the Claude computer use tool: you must not employ it to violate any laws or the Acceptable Use Policy. A second boundary concerns supervision. The tool, which lets Claude take screenshots and operate a mouse and keyboard in an environment you control, should not be given tasks that require perfect precision or that involve sensitive user information unless a human oversees the work. Both rules apply whichever supported model, such as Claude Opus 5.5, is issuing the actions.